Three freshly created keys later, the error is unchanged. A developer's slide-outline tool calls Claude from the browser with the required `anthropic-dangerous-direct-browser-access: true` header, and each attempt comes back as an authentication failure, so she keeps assuming that the key is bad.

The message text tells a different story. When an organization or workspace setting blocks a browser request, the Claude API returns a 401 `authentication_error` even though the credential is valid. The message begins:

```
CORS requests are not allowed for this Organization
```

Settings that cause this include legacy zero data retention (Legacy ZDR) and HIPAA readiness, and nothing in the Claude Console overrides the block. A new key doesn't address the cause. The fix is to move the call to her own back end, which holds the credential and sends a new request to the Claude API.